A school district's systems administrator locks down staff PCs with AppLocker. She has been drafting a folder-based exception for Claude and worries that she'll have to track Anthropic's different signing certificates as well.

A publisher rule is the better choice. Claude Desktop on third-party (3P) runs chats, tasks, and Code sessions on Windows through a signed binary called the agent helper, and in AppLocker it should be allowlisted by publisher rather than by path. Publisher rules match the publisher name. Anthropic's listed signing certificates, one issued October 2025 and one issued October 2026, share the name `Anthropic, PBC`, so the same publisher name applies to both.

Her folder-based draft is fragile because the helper's path under the standard installer includes a `<build-id>` folder, whose 12-character name differs from one build to the next.